**Startup exit: `Claude Code was unable to find CLAUDE_CODE_GIT_BASH_PATH path`**

Claude Code on Windows quit at startup with this message when its configured Git Bash path pointed at nothing. That behavior belonged to versions earlier than v2.1.219, which also ran whatever existing file the setting named as the shell, regardless of what the file was called. Starting with v2.1.219, a missing path no longer stops Claude Code: it auto-detects Git Bash and logs a warning shown by `--debug`. The setting involved is the `CLAUDE_CODE_GIT_BASH_PATH` variable.